The `--mode none` option of `aws bedrock put-account-data-retention` sets an AWS account's data retention mode to `none` on Amazon Bedrock's `bedrock-runtime` endpoint. In that mode, Amazon Bedrock blocks any model that would store requests or responses.

```bash
aws bedrock put-account-data-retention --mode none --region us-east-1
```

Use it only in accounts that have zero data retention (ZDR), and repeat it in each AWS region you use. Skip it where the account or project serves Claude Fable, since `none` can block Claude Fable, and contact your Anthropic account team. For an account or project set up for Enterprise Frontier Safeguards, ask that team before changing the mode.